# Planning calendar for operators of an Access Transparency log verifier

Some rules for verifying Anthropic's Access Transparency transparency log (beta, Compliance API) depend on dates or on release events. This list sorts them by trigger. A *checkpoint* is the log's signed commitment to its entries; a *leaf version* is the fixed set of fields in a log entry.

**On every fetch.** The fetch date decides which keys must sign a new checkpoint: those the Published key fingerprints table shows as signing that day, no matter which keys the API's key set returns. Keys with an algorithm the verifier does not support are excluded.

**Until February 12, 2027.** The ML-DSA-65 key is also excluded from the required set.

**On a planned rotation's switch date.** The checkpoint names either the old ECDSA key or the new one, and the verifier requires the one named.

**When a release for a new leaf version is published.** From then on, assume the organization's log can begin writing that version at any time. The response depends on the verifier:

- *With `axt-verify`, Anthropic's open-source tool:* install the release right away. Each release rebuilds only the versions defined when it came out. Version `0x01` works with all releases, and `0x02` requires `v0.2.0` or later. Run `axt-verify version` to see what is installed.
- *With a self-maintained verifier:* add the version's fields and the rule for which entries to rebuild before the log starts writing it.

The `axt-verify` upgrade reuses the install command:

```bash
go install github.com/anthropics/axt-verify/cmd/axt-verify@latest
```

Keep the `--org` value, the `--state` file and the schedule as they were. Since the newer release rebuilds earlier versions too, results stay the same until the log switches.